**Effects of retiring an MCP group**

Retirement of a group in the Model Context Protocol (MCP) project has two stated consequences: the group's documentation is archived, and its channels are marked inactive. These apply equally to working groups, which build concrete solutions, and to interest groups, which identify and discuss problems.